# Code review: upgrading an old script to the Claude Agent SDK for Python

The script under review was first written against early 0.0.x releases of the Python Claude Code SDK, which became the Claude Agent SDK in version 0.1.0. The submitted configuration follows, with values elided.

```python
from claude_agent_sdk import query, ClaudeCodeOptions

options = ClaudeCodeOptions(
    custom_system_prompt=...,
    append_system_prompt=...,
    settings=...,
    add_dirs=...,
)
```

**Comment 1, blocking.** Version 0.1.0 renamed `ClaudeCodeOptions` to `ClaudeAgentOptions` as a breaking change. Please update the import, the constructor call and any type references elsewhere in the project.

**Comment 2, blocking.** The two prompt arguments no longer exist as separate fields. Release 0.1.0 merged `custom_system_prompt` and `append_system_prompt` into `system_prompt`, again as a breaking change.

**Comment 3, informational.** These two options correspond to command-line flags. `ClaudeCodeOptions.settings` was added in 0.0.18 for `--settings`, and `ClaudeCodeOptions.add_dirs` was added in 0.0.19 for `--add-dir`. The class that carried them is the one renamed in 0.1.0.

**Comment 4, blocking.** The script's cost report still looks for a field called `cost_usd`. That name was replaced well before the product rename, since version 0.0.13 changed it to `total_cost_usd` in API responses. Read `total_cost_usd` instead.

Suggested configuration:

```python
from claude_agent_sdk import query, ClaudeAgentOptions

options = ClaudeAgentOptions(
    system_prompt=...,
    settings=...,
    add_dirs=...,
)
```